A five-day loop of New Zealand's South Island from Christchurch back to Christchurch is one sample request: one route per day, 3D terrain for exploring, and an elevation profile that appears on clicking a day. Another is a 3D terrain map of the climb from Mount Fuji's base to its summit, which travels the trail on a click of "Fly through" and slowly rotates around the mountain the rest of the time. Both are example prompts on the Claude marketplace page for the Mapbox connector.